A food science student has a fresh notebook open and a folder of label photos. She wants Claude to pull values out of them but has never called the Claude API from Python and doesn't know what to install first.

The Claude Cookbook recipe "Using vision with tools" starts with a short setup. One notebook line installs the `anthropic` Python SDK and `IPython`. The imports bring in `base64` for encoding image files, the `Anthropic` client class, and `Image` from `IPython.display`, which the recipe uses to show the label picture in the notebook. She then creates the client and stores the model name in a constant that the later request reuses.

```python
%pip install anthropic IPython
```

```python
import base64
from anthropic import Anthropic
from IPython.display import Image

client = Anthropic()
MODEL_NAME = "claude-opus-5-5"
```